# Design note: how the self-hosted runner Stop hook decides that work is unsaved

Claude Code self-hosted environments, in public beta on Team and Enterprise plans, can use a reference `Stop` hook that prompts Claude to commit and push at the end of a response. Its checks have to be correct across several checkout styles.

**Uncommitted work comes first.** The script runs `git status --porcelain --ignore-submodules=dirty -- . ':(exclude).claude/'`, and any staged, unstaged or untracked change triggers a prompt. All of `.claude/` is excluded, because the settings an operator seeds and the CLI's runtime state (scheduler lock, worktrees, routine state) are not work to push.

**Unpushed commits cannot be measured against `origin/*` alone.** The runner's default checkout uses init+fetch, which leaves `FETCH_HEAD` and no `origin/*` refs, while a clone-based checkout does have them. The script therefore counts commits on HEAD that neither reference reaches:

```sh
d="$CLAUDE_PROJECT_DIR"
base=""
git -C "$d" rev-parse --verify -q FETCH_HEAD >/dev/null && base="FETCH_HEAD"
if [ -z "$base" ] && [ -z "$(git -C "$d" for-each-ref --count=1 refs/remotes/origin 2>/dev/null)" ]; then
  exit 0
fi
unpushed=$(git -C "$d" rev-list HEAD --not $base --remotes=origin --count 2>/dev/null) || unpushed=0
```

When neither reference exists, the script exits silently instead of raising a false positive on a read-only turn.

**HEAD may not be on a branch.** By default the session starts on its outcome branch, which the runner creates after checkout. A custom setup that skips this step can leave a detached HEAD, and the count works there too. The script tests for it with `git symbolic-ref -q HEAD`, which exits 1 when HEAD is detached. In that case it asks Claude to create a branch and push it, and in other cases it asks Claude to push the checked-out branch. Neither message includes a branch name, since that text is untrusted.